Elias is writing failure handling for a legal-drafting assistant that pulls templates and instructions from a server. He waits for the server to send an error code when a downloaded file differs from its advertised size, and none ever comes.

No such code exists in the MCP Skills extension (`io.modelcontextprotocol/skills`), which serves skills (a `SKILL.md` file plus supporting files) over MCP. A digest, size, frontmatter, or manifest mismatch is a host-side condition rather than a protocol error. His assistant is the host, and it detects the mismatch itself by comparing content from `resources/read` with the retained skill entry, the metadata and file manifest used for loading.

On a mismatch, the host rejects the content and refreshes the entry with `skills/get`. If the manifest changed, it obtains any required approval again. JSON-RPC `-32602` and `-32603` cover other failures.